**Chat and Cowork unified: reporting delay**

Chat and Cowork unified data in the analytics dashboard is not always current. This label covers usage of the new unified Claude experience on Claude Team plans, where chat and Cowork are combined in one conversation. New activity can take up to two days to show up, so figures for the last day or two may be incomplete when an admin checks them.